**Q: When someone signs in to Claude for Government, will the audit feed tell me who it was? Some of our events seem to have no person attached.**

Sign-ins do name the person. In the Claude for Government Compliance API, the read-only feed of administrative audit events, an action by one of your own users carries that user's identity in `actor.user_id` and `actor.email_address`, and sign-in events are included. The events with nobody attached are most likely those whose actor type is `anthropic_actor`. That type covers actions taken by Anthropic personnel or automated systems, such as initial provisioning, and it deliberately leaves out any individual identity. Your collector has not dropped a field in that case, because there is no name to recover.